**In my RAG pipeline for Claude, I figured the user's question gets its own separate embedding model, since questions look different from documents. Right?**

No, the query goes through the same embedding model that was used for the document chunks. In retrieval-augmented generation (RAG), the user's question is converted into an embedding (a vector of numbers) with that model, and the result is also normalized, meaning scaled to a magnitude of 1.0, before it is compared with the stored embeddings.

Take an imaginary model that returns a medicine score and a software engineering score. The question "I'm curious about the company. In particular, what did the software engineering dept do this year?" is embedded as [0.1, 0.89]. After normalization it becomes [0.112, 0.993], and that vector is the one compared with the stored chunk embeddings.